**Q: Claude outputs a regex in my prompt eval. How do I score whether it's valid, in Python?**

Compile it. In code-based grading, where a program checks the syntax of what Claude generates, the regex validator passes the stripped output to `re.compile` and catches `re.error`:

```python
import re

def validate_regex(text):
    try:
        re.compile(text.strip())
        return 10
    except re.error:
        return 0
```

A pattern that compiles earns a perfect score of 10 from `validate_regex`. A pattern that raises `re.error` has invalid syntax and scores 0. This function answers only the syntax question. To learn whether the regular expression does what the test case asked for, pair it with a model grader, which evaluates whether the response addresses the task and is accurate.